# Design note: a plugin inventory from Claude Code data

**Goal.** Build a report of the Claude Code plugins used in our organization, drawing on the OpenTelemetry events we export to our own backend and on the Claude Code Analytics API.

**Governing rule.** Plugins are installed from marketplaces, and each marketplace sits in the official, community or third-party tier. That tier controls whether a plugin's name shows up in a record. The table gives what each feed reports when `OTEL_LOG_TOOL_DETAILS=1` is not set.

| Feed | Official | Community | Third-party |
|---|---|---|---|
| Plugin loaded event | name | `third-party` | `third-party` |
| Plugin installed event | name | name fields omitted | name fields omitted |
| Analytics API | name | name | `third-party` |

**Consequences for the design**

1. The schema for installed events must allow absent name fields. For non-official plugins the event drops those fields instead of filling them with `third-party`, unless `OTEL_LOG_TOOL_DETAILS=1` is set.
2. The string `third-party` means different things in different feeds. The Analytics API names official-tier and community-tier plugins and applies `third-party` to every other plugin. The loaded event applies it to community plugins too. Counts of `third-party` from the two feeds therefore can't be compared directly.
3. For community plugin names, the Analytics API is the feed that supplies them by default.
4. Masked loaded events can still be grouped by origin. Their `plugin.scope` field keeps reporting where a plugin came from, with values such as `org` when our managed settings enable the plugin and `user-local` for any other third-party plugin. These two are examples, so the report must accept other scope values.